A supervising professor wants each incoming student to have a single sheet of paper on the first day of the semester. The legal-clinic plugin in Anthropic's claude-for-legal repository produces one through the `--card` option of its `/ramp` onboarding skill:

```
/legal-clinic:ramp --card
```

The result is a printable one-page student reference card meant to be handed out on day one. It has four parts: a condensed table of the commands students use, a summary of what Claude can and can't help with, the verification habits taught in Part 4 of the walkthrough, and who to ask when stuck. That last item is the professor's name, taken from CLAUDE.md, the clinic's configuration file.